**Q: My rule of thumb is that a million Claude tokens holds about 750k words. Does that work for sizing input to Claude Mythos 5?**

Your figure describes models that came before Claude Opus 4.7. That release introduced the current Claude tokenizer (the component that splits text into tokens), and on it 1M tokens comes to roughly 555k words, or about 2.5M Unicode characters. Use those lower numbers when estimating what fits in the 1M-token context window of Claude Mythos 5. A 700k-word collection, for instance, came in under 1M tokens by the older estimate but exceeds 1M tokens on the current tokenizer. Both word counts are approximations.